Before downloading programs to preinstall on a Linux SSH host for Claude Desktop, an administrator has to know which version of each program to fetch. The answer depends on the Claude Desktop release that the connecting devices will run, so find that release in the Claude Desktop release notes. Its entry lists the remote server's version under the label `SSH helper version`, and the matching Claude Code version under `Bundled Claude Code version`. Note both before starting the download.